# Decision guide: set a field or leave it out in the Claude beta Messages API

Several fields in the Claude beta Messages API have a defined default or a defined meaning when they are absent. Four cases follow.

**Which browser tab should the action use?** The inputs for the browser toolset's `type`, `wait` and `zoom` tools accept an optional `tab_id`, either a string or null. If the active tab is the right one, the field can be omitted, because the active tab is the default. Acting on another tab calls for a `tab_id` that names it.

**Where should a double-click land?** The computer toolset's `double_click` tool takes `BetaComputerDoubleClickInput`. With `coordinate` set, the left mouse button is double-clicked at that (x, y) pixel position. Without it, the action happens wherever the cursor is now.

**Which prompt should summarize a compacted conversation?** `BetaCompactionConfig` compacts a conversation into a signed `compaction` block. Leave `instructions` out to use the server's own summarization prompt. Provide `instructions` to replace that prompt for the one request. A blank value does not replace anything, since empty or whitespace-only text counts as absent.

**What does the citation flag hold?** On `BetaCitationConfig`, the boolean `enabled` defaults to false. On `BetaCitationsConfigParam`, `enabled` is an optional boolean, so an object of that type is valid with or without it.